The Smooth UX plugin in the Claude marketplace names five techniques for making a web app feel responsive. First, every click answers, with pressed, busy and done states. Second comes optimistic UI with revert, where a predictable action updates at once and reverts if it fails. The remaining three are content-shaped skeletons for slow data, instant route feedback and cheap motion.